**Separately cached segments in a Claude prompt**

Cached segments are the parts of a Claude Messages API prompt that each end in their own `cache_control` breakpoint: tools, instructions, RAG (retrieval-augmented generation) context and conversation history. The pattern works well for four kinds of application. Agent systems that use multiple tools fit it, and so do RAG applications with large document contexts. It also suits long-running conversations that must maintain context, along with applications that optimize different parts of the prompt independently of one another.